How many different outputs could count as correct? That question settles much of how an eval of a Claude app gets scored. A flow that extracts an order total has one right number, and code can verify it for free. A flow that explains a refund policy can be worded correctly in many ways, so a judge has to assess it. In both flows the aim is the cheapest approach that really captures what the owner cares about while matching the form of the output. The approach chosen this way is the eval's grading method.